**I opened an old chat that came over from Claude for Government Web, typed a follow-up in Claude Desktop, and got a confirmation prompt. I already confirmed this in a different chat yesterday, so why again?**

The confirmation is per conversation. The first time you send a message in each conversation imported from Claude for Government Web (the web app), Claude Desktop shows a **Resume imported session?** prompt. Confirming in one imported conversation doesn't cover the others.

Select **Trust and resume** to continue the conversation. You will meet the same prompt when you first send a message in any other imported conversation.